**My lead asked me to justify spending time on caching in the API service for our Claude support chatbot. What do we actually gain?**

You can point to two benefits. Implementing caching can improve response times, so customers may get answers sooner, and it can reduce unnecessary API calls. Both are stated as things caching can do, so present them as expected gains and not as guaranteed numbers. Caching is one of the characteristics that the HTTP service wrapping your chatbot code could have, whether you built that wrapper with Flask, FastAPI or something else. It sits next to Server-Sent Events (SSE), which stream responses from server to client in real time, and context retention, which keeps conversations continuous.